**Q: So I saw someone being pretty nasty to another contributor in a claude-for-legal thread. It wasn't aimed at me, but it bugged me. Is there someone I can tell, and will my name end up everywhere?**

Witnesses can report too. The Code of Conduct of Anthropic's anthropics/claude-for-legal repository addresses anyone who experiences or witnesses unacceptable behavior, and it gives two routes. You can contact a project maintainer directly through GitHub, or you can open an issue if the report does not need to be private. On confidentiality, the document says all reports will be reviewed promptly and "treated as confidentially as the reporting channel allows." How private your report stays depends on the channel you pick, so contact a maintainer directly if it needs to be private.